**Hedging: expected benefit and added cost**

Hedging on the Claude API, meaning a second attempt started at a deadline with the first finisher kept, is expected to help mainly when slow tasks come from stalls or sampling variance. It offers little for tasks that are slow because they are long, since the second attempt is long as well. On the cost side, every task that reaches the deadline pays for an additional attempt, and pays less if the slower one is cancelled. The extra spend climbs with the share of tasks that get that far. Hedging is limited to operations safe to repeat.